Captions for a city aquarium's exhibit signs were submitted to Claude as a Message Batch, a group of Messages API requests sent together. The developer now holds the `batch` object and needs to know when the captions can be read and how to pull them out.

In the Anthropic TypeScript SDK, a batch has been processed once its `processing_status === 'ended'`. From that point, `client.messages.batches.results()` takes the batch's `id` and gives entries to iterate with `for await`:

```typescript
const results = await client.messages.batches.results(batch.id);
for await (const entry of results) {
  if (entry.result.type === "succeeded") {
    console.log(entry.result.message.content);
  }
}
```

Two separate checks are involved. The processing status describes the batch as a whole and says that results are accessible. The `entry.result.type` test applies to a single request, and the loop reads `entry.result.message.content` only for entries marked `"succeeded"`.